**Q: We gave a channel its own limited credential in Claude Tag, figuring that pins Claude to that key for the host. A colleague says our workspace key can still get used in there. Who's right?**

Your colleague is. The channel's credential takes priority only for the requests it covers. When it is limited to certain paths or HTTP methods, Claude handles any other request to that host with the next credential that covers it, checking the workspace scope and then the **Slack** scope (every connected workspace and channel). To keep a channel on one credential for a host, attach credentials for that host only at the channel's own scope, with none for that host on its workspace or on **Slack**.